An online bookshop's assistant has two home-made tools: one looks up catalogue entries and one pulls reader reviews. Both return links. Aisha, who runs the integration, needs to find out whether the assistant can open links that came out of either tool.

Her agent runs on Managed Agents, in beta on the Claude API (`POST /v1/agents`, header `anthropic-beta: managed-agents-2026-04-01`). In the returned agent, the `web_fetch` config of the `agent_toolset_20260401` toolset has `url_sources`, and its member `client_tool_results` controls which custom tools' results contribute URLs that may be fetched. A null value means it was not set, which allows the results of every custom tool. If `url_sources` itself is null, every source is allowed too.

```python
# config is the parsed web_fetch entry from the toolset's configs
sources = config["url_sources"]
all_custom_tools_allowed = sources is None or sources["client_tool_results"] is None
```